# Prompt injection in Claude for Excel

A prompt injection is a hidden instruction placed inside content that an AI system reads, written to make the system do something its user did not intend. Claude for Excel, the add-in that lets Claude answer questions about and edit open workbooks on Pro, Max, Team, and Enterprise plans, is exposed to this risk because it reads spreadsheet content and can also change it.

The risk comes with files from external sources. Downloaded templates, vendor files, and data imports can all contain prompt injections that try to trick Claude into unintended actions. Hidden instructions in such a file can manipulate the add-in into extracting data, modifying records, or performing destructive actions. For that reason, Claude for Excel should be used only with trusted spreadsheets.

Testing has shown that this can happen. It identified scenarios in which Claude for Excel, when allowed to act without verification, can be manipulated in three ways:

1. It can be led to extract sensitive information.
2. It can be led to modify critical data.
3. It can be led to perform destructive actions.

The add-in includes a point at which a person can verify. When Claude proposes a risky operation, the user is asked to confirm, and the confirmation comes before the operation runs. That request should be reviewed carefully, and most carefully when the file came from an external source. Consider a user who asks only, "Find the source of the #REF! error in the summary tab," and then receives a request to confirm a destructive change to data. The proposed action does not match what the user asked for, and the confirmation is the moment to notice the mismatch and withhold approval.